To pick the cheaper model for each question, a car-repair manual chatbot runs a small routing function. Most of its input is reused, stored text, and the function prices that at one tenth of normal input for every model.

A single ratio misranks the options. With prompt caching on Claude Platform, a cache read costs a share of the model's base input price, and the share varies:

- 2.5%: Claude Fable 5.2, Claude Mythos 5.2, Claude Fable 5.1, Claude Mythos 5.1
- 5%: Claude Opus 5.6, Claude Opus 5.5, Claude Sonnet 5.6, Claude Sonnet 5.5
- 10%: other models

Reading a million cached tokens costs $0.20 on Claude Fable 5.2 (2.5% of $8) and also $0.20 on Claude Opus 5.6 (5% of $4). On Claude Sonnet 5.6 it is $0.10 (5% of $2). The router needs a per-model lookup.